A Claude plugin that was just published may not show up for colleagues for a few minutes, even in a Team or Enterprise organization that skips review. Without review, publishing sends the plugin to the organization's library, where every member can install it. A short delay before others see it listed points to security scanning: when the organization has that turned on, the plugin stays unlisted for others until the scan is passed.